Does an application built on `claude-mythos-preview` have a way to upload a file once and reuse it by ID? It does, because that model is supported by the Claude Files API. The feature also supports `claude-mythos-5`, `claude-mythos-5-1` and `claude-mythos-5-2`, along with the Fable models `claude-fable-5`, `claude-fable-5-1` and `claude-fable-5-2`. A given `file_id` can be used in a Messages request as long as the chosen model supports that file's type.